**Before I schedule a maintenance window: does creating a workspace for EFS force a key rotation across our current projects?**

No rotation is needed on that account. On Claude Platform, adding a new workspace doesn't alter the workspaces you already have, and their Developer API keys stay as they are. That makes a separate workspace the way to apply Enterprise Frontier Safeguards (EFS, in beta) to only some traffic, since EFS covers every request in a workspace where it has taken effect. The work falls on the callers you want under EFS. They need to send the new workspace's Developer API key or workspace ID, because that value decides which workspace a request uses. Callers you don't touch continue using their current workspace.